Halfway through a week-long tabletop campaign, an AI game-master app starts getting 400 errors. The third-party rules service it depends on shipped an update overnight and now offers a different list of actions.

A Model Context Protocol (MCP) server can change its tools at any time, and when an unpinned list changes, the next request can fail the prefix check on thinking blocks with a 400. The MCP connector (beta, Messages API) has a remedy: the `mcp_toolset` entry accepts an optional `tools` array, a pinned copy of the server's tool list. With it, a server-side change doesn't alter what Claude receives partway through a conversation.

Pinning requires the `mcp-client-2026-09-15` or `mcp-client-2026-11-21` beta header, under which the API records the list each server returns; `mcp-client-2025-11-20` doesn't support it. The app sends only one MCP beta header that its platform accepts, since combining `mcp-client-2026-11-21` with another `mcp-client` header returns a 400 error.